`Authorization: Sentry-Bearer` is the header that an org-issued Sentry token needs, and that token is the one that would work when an organization rejects the user-bound MCP OAuth token in the Sentry triage Managed Agents quickstart. The vault, however, can only send `Bearer`. For this case the quickstart's CLAUDE.md tells Claude not to loop on re-authorizing. Claude instead shows the user the README's "Known limitations" and the `sentry-cli` alternative it points to.